Take the 15 models that support task budgets on the Claude API and remove Claude Mythos Preview. The remaining 14 are exactly the models that three other platforms support for this beta, which lets a Messages API request give an advisory token total for an agentic loop. Those platforms are Claude Models on Google Cloud (Google managed), Claude Models on Google Cloud (Anthropic managed) and Microsoft Foundry (hosted on Anthropic). The Azure-hosted form of Foundry is not among them.